Three engineers at a car rental company disagree over lunch. They want the safety data from their Claude booking assistant kept in a bucket in their own AWS account, but each prefers a different way of provisioning it.

Customer-owned storage, part of Enterprise Frontier Safeguards (EFS, in beta), keeps a workspace's Sealed Safety Data in such a bucket. On Amazon S3 it needs a bucket, a KMS key and IAM roles, and it supports three routes:

- Deploy a CloudFormation stack.
- Apply a Terraform file.
- Use your own tooling, building from the CloudFormation template.

With the first two, one file creates every resource, while with the third you create each one yourself. Whichever engineer wins, the starting point is the same: the **Create in AWS** step of the **Connect storage** dialog in the Claude Console.